The Zoom User OAuth callback, described in the Zoom plugin's Authentication Guide, occurs after the user grants permission. Zoom redirects to the app's callback URL with `code` and `state` query parameters, as in `https://yourapp.com/callback?code=AUTH_CODE&state=STATE`. The app then exchanges the code for tokens with a form-urlencoded POST that uses Basic auth, the base64 encoding of the client ID and client secret:

```bash
curl -X POST "https://zoom.us/oauth/token" \
  -H "Authorization: Basic $(echo -n '{clientId}:{clientSecret}' | base64)" \
  -H "Content-Type: application/x-www-form-urlencoded" \
  -d "grant_type=authorization_code&code={authCode}&redirect_uri={redirectUri}"
```